**`sandbox_egress_restricted`**

`sandbox_egress_restricted` is an error code that the Claude API's Delete RBAC Group endpoint (`DELETE /v1/organizations/rbac_groups/{rbac_group_id}`) can return. Its HTTP status is 403, and the code is found in the response body as the value of `error.details.error_code`. The endpoint belongs to the RBAC Groups API, which Claude Enterprise organizations alone can use, and it may also return the API's general HTTP errors.